# Worked Example: Refining a Summary With and Without Claude Prompt Caching

An application server asks Claude to summarize a long text, and the user then asks for a revision.

**Request 1** contains one user message: "Summarize this long text:" followed by the text. Before producing the summary, Claude tokenizes the message into smaller units, creates an embedding (a mathematical representation) for each token, and adds context from the surrounding text. Output generation comes after those steps.

**Request 2** is the follow-up, and it carries three things:

- the original "Summarize this long text:" message, unchanged
- the summary that Claude returned
- a new user message beginning "The summary needs more focus on"

**Run A, prompt caching off.** Claude analyzed the long text moments earlier, yet it has to process that first message all over again, because the work from Request 1 was not kept.

**Run B, prompt caching on.** Prompt caching is the Claude feature that saves processing work so that later requests can reuse it. During Request 1, Claude processes the message and writes the computational work to a cache. In Request 2, Claude sees the same first message and reads the earlier work from the cache instead of starting over on it.

Request 2 in Run B executes more quickly than in Run A, and the processing that reuses cached work costs less.

The result depends on two conditions. The repeated message must be exactly the same content that was sent before, since caching helps only with exact repeats. Request 2 also has to arrive while the cache is still alive, which the Claude Academy course "Claude with Google Cloud's Vertex AI" puts at 5 minutes.